Kenji runs a small ferry company's weather kiosk. The agent behind it should answer with his two forecast functions and nothing else. So far he has added a line to the prompt asking Claude to leave the built-in tools alone, and he would prefer a real setting.

In the Claude Agent SDK, an empty `tools` option does this. Passing `tools: []` removes all built-in tools from Claude's context, so Claude can only use his MCP tools, the custom functions registered through `mcpServers`.

```typescript
options: {
  tools: [],
  mcpServers: { weather: weatherServer },
  allowedTools: ["mcp__weather__*"]
}
```

In this TypeScript snippet, `weatherServer` is the in-process server that he built with `createSdkMcpServer()` to hold both forecast tools. The empty array governs availability, which is whether a tool appears in context. The wildcard `mcp__weather__*` in `allowedTools` is a permission setting that covers every tool the server exposes.